**Are `Plugin directory does not exist` and `Plugin directory not found at path` the same Claude Code error? They look like two wordings of one problem.**

They are different messages about different things. `Plugin directory does not exist: <path>` is a hook failure. It appears after `Failed to run:` when the directory your session loaded a plugin's hooks from is gone from disk, and the first step is to run `/reload-plugins` at the Claude Code prompt.

`Plugin directory not found at path: <path>` concerns a marketplace entry, where a marketplace is a catalog that Claude Code installs plugins from. Match the exact wording you saw before choosing a fix.